**Q: We're a .NET shop and can't decide how to build our Zoom Video SDK app for Windows. One team has an old WinForms tool, another wants something modern, and a third keeps asking about other platforms. Any guidance?**

The Zoom plugin's UI Integration Guide for Zoom Video SDK Windows covers each case. For an existing WinForms app, it recommends WinForms plus C++/CLI, calling that a natural integration. For a modern .NET UI, it recommends WPF plus C++/CLI, citing XAML and data binding. C++/CLI here means the wrapper layer that connects C# to the native SDK. For cross-platform .NET, its advice is softer: consider Avalonia, which it describes as "WPF-like but cross-platform."